`workspaces` is the required parameter that sets which of an organization's workspaces a Claude API telemetry destination (an OpenTelemetry endpoint) covers. Its `type` takes one of three values. With `"all"`, every workspace in the organization is covered, and `workspace_ids` is not accepted. With `"include"`, coverage is limited to the workspaces on the list. With `"exclude"`, every workspace is covered apart from those on the list.

```json
{
  "workspaces": {
    "type": "include",
    "workspace_ids": ["wrkspc_..."]
  }
}
```